**When a prompt only asks for the right shape**

A property listings site uses Claude to turn agents' free-text notes into records with a price, a room count and a neighborhood. The developer asks for that shape in the prompt, then runs cleanup code and retries whenever a reply fails to match what the database expects.

Structured outputs on the Claude API address this, because the feature enforces a schema, a formal description of the shape that a reply must have. It is configured with `output_config.format`. The developer would describe the listing record as a schema and set up `output_config.format` for it.

The feature also involves grammar compilation and caching, which is worth understanding before a launch. Usage of `output_config.format`, schema enforcement, and the compilation and caching behavior are covered at `https://platform.claude.com/docs/en/build-with-claude/structured-outputs.md`.